A semiconductor firm's internal changelog prints a line under each test-bench extension for Claude: "staff are running commit 9fceb02". The developer fills that line from the commit hash attached to the extension's repository-backed collection.

That hash is `last_sync_read_sha` on the marketplace object in the Plugins API for Claude Enterprise, and it supports a narrower claim. It records the commit that the last synchronization read from the repository, for example `9fceb02d0ae598e95dc970b74767f19372d61af8`. It is not necessarily the commit that the served plugin versions came from, so the changelog line can be wrong.

The line is accurate when reworded as "last commit read from the repository". To show which version members are served, the changelog can read the plugin's `served_version_id` with the `read:plugins` scope. The template also needs an empty state, since `last_sync_read_sha` is `null` for a marketplace that is not synchronized.